Leila switches between a personal and a company Anthropic account on one laptop. Rerunning setup for her error-fixing project, she gets a message that says `refusing to apply`.

The Sentry autofix quickstart (anthropics/claude-quickstarts) keeps a lockfile, `claude-lock.json`, with the IDs of its agent, environment and vault. The lockfile also records the organization and workspace, so running `ant apply` under a different profile is refused rather than silently creating copies of those resources. Checking the active profile first avoids the mismatch:

```bash
ant auth status
```

A `--force` flag exists, but the project's CLAUDE.md tells Claude to show the user the reason for a `refusing to apply` message before reaching for it. Leila reads the reason, and if it is the wrong profile, she signs in to the one the lockfile records.